**Which credentials for Claude API user profiles? Same ones to create them and to send their IDs?**

The requirements differ. User profiles, the records that attribute Claude API traffic to individual end customers, are created in the organization that serves those customers, and both kinds of credential come from that organization.

| Task | What the credential needs |
| --- | --- |
| Create and manage user profiles | An access token with the `workspace:developer` scope, plus the developer role or higher |
| Send user profile IDs on requests | The ability to call the Messages API |

Workload Identity Federation is one way to get the access token. An Admin API key isn't needed. For sending IDs, any credential from the organization that can call the Messages API will work.